A developer making a desktop assistant for a print shop has drafted house rules: always pick matte paper, never change the default printer. She wonders whether enabling screen control will overwrite them, and whether she must explain the sandbox to the model herself.

Neither concern applies. When a Claude API request includes the computer use tool (`computer_toolset_20260801`, here with Claude Opus 5.5), the API generates a system prompt specific to computer use. It resembles the tool use system prompt but opens with:

> You have access to a set of functions you can use to answer the user's question. This includes access to a sandboxed computing environment. You do NOT currently have the ability to inspect files or interact with external resources, except by invoking the below functions.

Her rules go in the `system` parameter, which is still respected and is used to build the combined system prompt.